**Questions and answers: contributor input in validate-plugins**

These questions concern the validate-plugins composite action in anthropics/claude-plugins-community, which validates Claude plugin marketplace repositories in CI. An entry's `source` says where its plugin comes from, and invariants are the action's numbered static rules.

*What stops shell metacharacters in a `source`?*
Invariant I9 requires all string fields under `source` to contain no shell metacharacters.

*Is that check the only protection?*
No. Beyond the invariant checks, `assert_safe_*` helpers re-validate every contributor-controlled value (`url`, `repo`, `sha`, `path`) immediately before shell use. The action also double-quotes each interpolation and puts `--` end-of-options markers on all git invocations.

*What happens when the Claude Code CLI adds a new kind of source?*
It is hardened automatically. The invariants are shape-agnostic, which means they are applied to whichever fields are present on `source`.

*How is a vendored plugin checked?*
Invariant I8 covers it. The vendored `source` path has to exist, and it has to contain `.claude-plugin/plugin.json`. I8 is one of the four codes in the default `warn-invariants` value, `"I1 I3 I5 I8"`, so it is treated as WARN instead of ERROR unless that input is changed.

*Can an entry point the clone at an arbitrary host?*
The SSRF guard checks the URL host against the `allowed-hosts` input ahead of any clone. A bare IP address is always rejected.

*What permissions should the calling workflow have?*
It should set `permissions: contents: read`.